**I'm new to crypto and prices alone don't tell me much. Does the CoinGecko connector give Claude anything about the projects themselves or what's in the news?**

Yes, it offers both. Beyond price data, the CoinGecko connector for Claude can pull project fundamentals, and it can retrieve crypto news. The news comes at two scopes: globally, for catching up on crypto as a whole, or for a single coin, when only one asset is of interest. A newcomer researching one coin could ask Claude for that project's fundamentals and then for news about the same coin, or ask for global crypto news to get a wider view.